Searching a C# codebase for `allowed_hosts` returns nothing, so the developer of a warehouse label-printing agent concludes that its sandbox can't be contacting Claude. The search term was wrong for the language. In the C# and Go SDKs the setting is `AllowedHosts`, in Java and PHP it is `allowedHosts`, and `allowed_hosts` is the base spelling.

The setting matters in Claude Managed Agents (beta), where the Claude API rejects some calls from cloud sandboxes with `limited` networking. The restrictions apply when two conditions both hold:

1. The allowed-hosts setting lets code in the sandbox reach `api.anthropic.com`.
2. That sandbox code calls the Claude API.

He should search again for `AllowedHosts`, check whether it opens `api.anthropic.com`, and then look through the sandbox scripts for Claude API calls. Any call that the restrictions affect moves out of the sandbox.